**Claude Security and Claude Mythos 5.2**

Claude Security, an Anthropic product that runs scans, began scanning with Claude Mythos 5.2 when Claude Fable 5.2 and Mythos 5.2 were released. Anthropic's changelog wording is that "Claude Security now scans with it." Mythos 5.2 is the same model as Fable 5.2, offered to organizations in the Cyber and Life Sciences Verification Programs.